**How to build and submit a mobile app with the Expo connector**

The Expo connector on the Claude marketplace handles cloud builds and store submissions. According to its listing, the agent gets build machines for release builds as on-demand cloud compute, alongside iOS simulators and Android emulators for testing.

1. **Connect a developer account.** Submitting to the App Store and Google Play requires an Apple or Google developer account connected on expo.dev. Confirm that connection before asking the agent to submit.

2. **Start the build.** Ask the agent to start a cloud build. Among the connector's six build tools, `build_run` is the one named for running a build.

3. **Inspect it.** The connector can inspect cloud builds and read build logs. The tools with matching names are `build_info`, `build_list` and `build_logs`.

4. **Cancel if needed.** A cloud build can be cancelled as well as started, and the tool list includes `build_cancel`.

5. **Submit.** With the developer account in place, the agent can submit the app to the App Store or Google Play. The sixth build tool, `build_submit`, carries the name of that step.

Teams that want automation around these steps can turn to a separate feature, CI/CD workflows. CI/CD stands for continuous integration and continuous delivery. Through this feature the agent can create Expo workflows, validate them, run them, and monitor both the workflows and their job logs.